**Q: I'd like my Daily brief agent to look things up online. The allowlist in `environment.yaml` would still restrict `web_search` and `web_fetch` if I enabled them, wouldn't it?**

It would not. Those two tools run outside the sandbox, so the allowlist in `environment.yaml`, the file that defines the agent's environment, does not apply to them.

For that reason the Daily brief quickstart for Claude Managed Agents, in the anthropics/claude-quickstarts repository, keeps `web_search` and `web_fetch` disabled in `agent.md`, and its CLAUDE.md says to leave them that way. The agent gets its material by other routes: it calls Slack with `curl` and reads GitHub through the GitHub MCP server with a read-only token.